**The `message` field of an MCP progress notification**

`message` is an optional value in the `params` of a `notifications/progress` message, which a Model Context Protocol (MCP) server sends to report on a client's request. According to specification version 2026-07-28, the field SHOULD provide relevant human-readable progress information. It sits beside `progressToken`, `progress` and the optional `total`:

```json
"params": {
  "progressToken": "abc123",
  "progress": 50,
  "total": 100,
  "message": "Reticulating splines..."
}
```